**Q: Real conversations would make much better eval inputs for our Claude app than anything I could write. Is there a step before I query for them?**

There is one, and it's mandatory. When eval inputs come from production traffic, you must ask the data-handling questions: retention, and PII (personally identifiable information). Timing is part of the rule. Ask before you pull the data. Raising these questions after the input file has been committed to the repository is too late and is a known way for eval-building to go wrong. So the order is to ask about retention and PII, get the answers, and only then extract the traffic and build your input set from it.